**Recurrence and escape compared: what the `ncr-writeup` skill says is at stake**

The `ncr-writeup` skill belongs to Claude for Manufacturing, an Anthropic plugin in the anthropics/claude-plugins-official repository on GitHub. Its reference on recurrence and escape pairs two steps in writing a nonconformance report (NCR). Both are widely agreed to be necessary, and both get dropped because they come due when everybody is busy, which is why the skill automates them. They guard against different harms.

| | Recurrence | Escape |
|---|---|---|
| Question | Has this happened before? | Did a nonconforming part reach a customer? |
| The more serious case | A repeat after a closed CAPA (corrective and preventive action) | A missed customer notification |
| Measured against | A first occurrence | The defect itself |
| Consequence, according to the skill | A systemic audit finding instead of a minor observation | A breach that costs approved-supplier status |

On the recurrence side, the skill argues that a repeat after a closed CAPA means the fix failed, was never really implemented, or treated a symptom. That alters both the next steps and the list of people who need to know. To find repeats, Claude searches prior NCRs and closed CAPAs in the plant's quality document library by part number, by defect on any part, by process, operation or cell, and by supplier or material lot. The defect search reveals a process problem under another part number, the process search points to a machine or setup, and the supplier search supplies the signal that routes into the plugin's Chain 5.

On the escape side, the pressure comes from time. The skill says that an escape usually opens a contractual notification window, often 24 to 48 hours in automotive and aerospace. It classes a defect as a quality event and a missed notification as a breach.